**What an output style is suited for**

An output style in Claude Code is a set of instructions that applies to every response in a session and can be switched with one command, such as `/output-style concise` (Claude Code v2.1.269 or later). It fits when all responses should share a voice, length, or format, or when Claude should take on a different role. Nothing enforces a style, because it's only an instruction Claude follows. A need that covers fewer than all responses, or that has to happen without fail, is better met by another feature, such as a skill or a hook.